**Rewriting a loose grading instruction**

A first draft of grading instructions for a Claude app might say "rate helpfulness 1-5". Nothing in that line names a property to look for in the text. Compare "the response cites at least one source from the context", which can be confirmed or rejected by reading the response, as can "the response does not fabricate API parameters". Specific, checkable statements of this kind are what an eval rubric should contain, whether the judge model scores outputs one at a time or chooses between a pair.